At a regional nonprofit, Elise handles outreach and wants more websites to link to the organization's guides. She needs to see who links to them now, what wording those links use, and where similar organizations have earned links. The Ubersuggest plugin for Claude has backlink features for this; a backlink is a link from another site. Its marketplace listing says it provides backlink and referring-domain data, anchor texts (the clickable words of a link), backlink overview metrics and backlink opportunities from competitors. The plugin's tools include `backlinks`, `backlinks_overview`, `linking_domains`, `anchor_texts` and `backlink_opportunity`. Once Elise connects her Ubersuggest account, she can ask Claude in plain language for an overview of her site's links and then for opportunities from competitors, within her Ubersuggest plan limits.